**Testing a Windows device before a Claude Desktop rollout**

An IT team deploying Claude Desktop for Claude for Government may want to know whether a Windows device can start the virtual machine that Cowork (the app's agentic workspace) uses, without installing software or signing in first. The tool for this is the Cowork readiness check. Give it administrator rights when you run it, so that it can read the service logon right. Most, though not all, of the Cowork virtualization requirements are verified this way.